A team automating checks on a shipping dashboard finds that tracking numbers are printed in tiny type. Their workaround is to raise the browser's magnification and capture the whole screen again, which rearranges the layout.

The browser use tool on Claude Platform (`browser_toolset_20260801`) has two capture members, both run by the team's own browser automation. `screenshot` captures the viewport and returns an `image` block, with `tab_id` as its only, optional, input. `zoom` is meant for closer inspection of small text or controls: it takes a `region` and returns that area cropped and upscaled as an `image`.

The region is `[x0, y0, x1, y1]` in viewport pixels, so a `zoom` input looks like this:

```json
{ "region": [400, 220, 760, 300] }
```

`zoom` accepts an optional `tab_id` too, and both members default to the active tab. The API doesn't validate coordinates, so the executor checks them against its viewport.